**Can I switch Claude's other languages off?**

*English-only product here. Which setting disables multilingual mode?*

Multilingual support isn't a mode that you toggle. It is always on in the Messages API and always on in Managed Agents, the two APIs that offer it. Left alone, Claude models such as Claude Opus 5.6 infer the response language from the conversation. To get English replies, state the language in the system prompt, the most reliable place because the instruction stays stable across every turn. In Python with the Messages API:

```python
client = anthropic.Anthropic()

message = client.messages.create(
    model="claude-opus-5-6",
    max_tokens=1024,
    system="Always respond in English, regardless of the language the user writes in.",
    messages=[{"role": "user", "content": "¿Dónde está mi pedido?"}],
)

print(message.content)
```